Most of your end customers reach Claude without trouble, but requests attributed to one of them are being refused. If you run on Amazon Bedrock or Claude Models on Google Cloud (Google managed), consider the state of that customer's user profile: either platform can refuse requests when the profile has an open restriction or ban. One caution applies if you created your user profiles in an organization on Claude Platform on AWS, since profiles there don't always report restrictions or bans.